A father of three is browsing concert tickets through Claude and is still undecided about the date. He worries that a loosely worded message could end with a charge he never meant to make.

Anthropic described how this works when it announced connectors for everyday life on April 23, 2026. A connector gives Claude access to a service, such as StubHub, on the user's behalf. According to Anthropic, Claude suggests connectors and makes recommendations, but the user stays in control of its actions. In Anthropic's words, "before it books or purchases something on your behalf, it's designed to check with you first." The father can therefore ask for options and compare them in the conversation, and Claude is designed to come back to him before any purchase is made.